The ICD-10-CM Coding Skill in the Claude for Healthcare plugin depends on the bundled ICD-10 Codes connector for its code lookup. If that connector is unavailable, the skill stops and asks for it rather than producing diagnosis codes from memory. Its README gives the reason: "unverified recall is the main source of stale-code-set errors."